**TypeScript and Go workers: which MCP library, and which option carries auth?**

*My Python prototype connected without credentials, but the production server checks them.*

When a self-hosted worker wraps an MCP server as custom tools in Claude Managed Agents (beta), credentials for that server are configured on what you hand to the MCP transport. The option differs by language:

- **TypeScript:** run `npm install @modelcontextprotocol/sdk`, and pass credentials through the transport's `requestInit`.
- **Go:** run `go get github.com/modelcontextprotocol/go-sdk`, and pass credentials through `HTTPClient`.
- **Python:** if you keep the prototype, configure the `http_client` that you give to the MCP transport.

Install the MCP SDK alongside the Anthropic SDK, whose client-side MCP helpers convert the server's tools into tools that the worker can run.